In a table where competitors fill the columns, the subject company of a pitch deck should look different from the others. Placing it in the rightmost column does this, and so does drawing a border around it, giving it a different background color or setting it in bold. These examples come from the guidance on competitive landscape slides in `slide-templates.md`, the content mapping reference for the Pitch Agent plugin's pitch-deck skill in the anthropics/financial-services repository on GitHub.